**In the FDA protocol template that ships with Anthropic's clinical-trial-protocol skill, where do I write how adverse events get classified? Do I type directly under 8.3.3?**

No. In FDA-Clinical-Protocol-Template.md, an asset of the clinical-trial-protocol skill in the anthropics/healthcare GitHub repository, section 8.3.3 "Classification of an Adverse Event" is a heading that stays empty. Its instruction reads: "No text is to be entered in this section; rather it should be included under the relevant subheadings below." Your description of how adverse events (AEs) will be classified belongs in those subheadings, which include 8.3.3.1 Severity of Event and 8.3.3.2 Relationship to Study Intervention.